**Claude Academy enrollment statuses in the API: what are the options?**

There are four. The Claude API's Academy Enrollments reference defines the `AcademyEnrollmentStatus` type as one of these variants:

```
AcademyEnrollmentStatus = AcademyEnrollmentEnrolledStatus or AcademyEnrollmentInProgressStatus or AcademyEnrollmentCompletedStatus or AcademyEnrollmentWithdrawnStatus
```

In plain words, the status is enrolled, in progress, completed or withdrawn. An Academy Enrollment is one member's record in one Claude Academy course, and the API lists an organization's enrollments at `GET /v1/organizations/academy/enrollments`. Code that branches on `AcademyEnrollmentStatus` has four cases to cover, and the withdrawn variant is one of them alongside enrolled, in progress and completed.